`present_metrics` is where the merchant agent in Anthropic's anthropics/commerce-agents repository puts a rate recommendation that the operator has not picked yet. Under the pricing-promotions skill, such a recommendation goes out as figures in `present_metrics`. The drivers, the factors behind those figures, are explained in Claude's own text alongside them.